**Redeploying without cutting off the agent's memory upload**

A language-tutoring app runs an agent that records each learner's progress in memory files. The deploy script kills the worker process outright, and the developer worries about sessions that are in progress at that moment.

With the Python SDK's `EnvironmentWorker`, which claims sessions for Claude Managed Agents self-hosted sandboxes (beta), she should cancel the task that runs `worker.run()`. Cancellation lets the worker stop its in-flight work item and upload changed memory files before it exits, which is why it is preferred to killing the process.

Inside her async `main()`, with `asyncio`, `contextlib`, and `signal` imported and `worker` already built, she connects two signals to the task:

```python
task = asyncio.create_task(worker.run())
loop = asyncio.get_running_loop()
for signum in (signal.SIGINT, signal.SIGTERM):
    loop.add_signal_handler(signum, task.cancel)
with contextlib.suppress(asyncio.CancelledError):
    await task
```

Either `SIGINT` or `SIGTERM` now calls `task.cancel`, and the resulting `asyncio.CancelledError` is suppressed. Her deploy script should send one of those signals and let the process exit.